**Edit versus delete: who wins?**

*Terse version. Self-hosted Claude Managed Agents, `read_write` memory store. One side edits a memory, the other deletes it. Winner?*

The edit, in either direction. When both happened since the previous sync, the worker (your process that syncs the store with the sandbox) keeps the changed content at its next sync.

If the store's copy changed and the agent deleted its file, the worker writes the store's version back to the sandbox. The agent's deletion is lost, the agent isn't told, and the only sign is a warning in the worker's log. If the memory was deleted in the store and the agent changed its file, the worker creates the memory again from that file, which undoes the deletion. This applies to `access: "read_write"` stores in the beta.